**How can I tell whether a workflow used one of the agents I configured or made up its own?**

Read the thread's `agent` field. In Claude Managed Agents (beta), each agent in a workflow run (the execution of a program that the session's agent wrote) works in a session thread, and `agent` shows which agent that thread runs.

An agent that you listed in the `predefined_agents` list of `workflows`, inside the `multiagent` block, appears with its `id` and `version`. The thread of a subagent that you listed shows them too. An agent that the workflow itself defines is called an inline agent: its `agent` has `type` `inline` and neither an `id` nor a `version`, so code that reads those two fields must allow for their absence.